**Q: Claude for Government, org owner here. How do I get to the org-wide settings?**

Open the organization view of the Claude for Government admin portal, then go to **Settings > Config**. That takes you to the organization-level Config page, where an organization owner sets product behavior for everyone in the organization. Check that you are in the organization view, because a Config page also exists at the tenant level. The two work the same way and list the same settings, so the view you start from matters.